**Q: I typed `/exit` inside `claude attach <id>` and landed in agent view instead of my shell. Bug?**

No, that's the behavior Claude Code v2.1.198 introduced. Inside `claude attach <id>`, which enters a background session's full conversation, both `←` and `/exit` began returning to agent view instead of exiting to the shell.

Press `Ctrl+Z` when the shell is where you want to go, since v2.1.198 had that key return to the shell from an attached session. Agent view is the screen that `claude agents` opens to list your background sessions. It is in research preview, so keyboard shortcuts may change.